**Raw YUV and PCM files from the Zoom Meeting SDK for Linux**

Raw YUV video files and raw PCM audio files captured with the Zoom Meeting SDK for Linux have no headers. Because of that, the format must be stated explicitly whenever ffplay plays them or ffmpeg converts them. The Zoom plugin's Linux guide does this with command-line flags: size, pixel format and `rawvideo` for video, and sample format, rate and channel count for audio.

```bash
ffplay -video_size 640x360 -pixel_format yuv420p -f rawvideo video.yuv
ffplay -f s16le -ar 32000 -ac 1 audio.pcm
```